An agent in the Claude Managed Agents beta that should work from Linear and stop using the web can be reconfigured in one request, provided its session is `idle`. The request lists the complete set of tools and MCP servers, since anything supplied replaces the earlier arrays in full. It also sets the toolset's default permission policy to `auto`. In the Python SDK the method is `client.beta.sessions.update()`:

```python
client.beta.sessions.update(
    session.id,
    agent={
        "tools": [
            {
                "type": "agent_toolset_20260401",
                "default_config": {"permission_policy": {"type": "auto"}},
                "configs": [
                    {"name": "web_fetch", "enabled": False},
                    {"name": "web_search", "enabled": False},
                ],
            },
            {"type": "mcp_toolset", "mcp_server_name": "linear"},
        ],
        "mcp_servers": [{"type": "url", "name": "linear", "url": "https://mcp.linear.app/sse"}],
    },
)
```